A charity's donor-newsletter tool wants to chart how long each timed agent job takes to launch. The developer pairs "began" and "outcome" notices by arrival time, and the pairs get crossed when two jobs overlap.

Claude Managed Agents webhooks (beta) provide a proper key. `deployment_run.started` carries the run ID in `data.id`, and the `deployment_run.succeeded` or `deployment_run.failed` event for that run carries the same `data.id`. Store the start under that ID and look it up when the outcome arrives. Here "succeeded" means the run created its session and "failed" means it did not.

One limit affects testing: only scheduled runs of a deployment emit `deployment_run` events. A manual run sends none, so it never appears on the chart, and checking the pairing logic against real deliveries requires waiting for a scheduled run.